Reviewing a rising AI bill, a finance partner asks the product team whether other companies send simpler jobs to cheaper models from the start. Pendo, at the time of its Q&A with Anthropic, did not. Zain Lakhani, Pendo's Chief AI Officer, said that all of the tasks for Pendo's agent, which runs on Claude Managed Agents, were using the most capable model. The company accepted the cost deliberately: "We're OK with burning token spend in exchange for intelligence. Whatever is the smartest, all the time." Optimization was left for later, he said. His remark followed Pendo's evaluation result, a 90%+ success rate as judged by its product managers, after which Pendo saw no reason to switch.